**Checking workspaces before the next notice arrives**

An event-ticketing company sends all of its concierge chats with user profiles, across several workspaces on Claude Platform on AWS. The developer writing the investigation runbook needs to say where reviewers find a flagged conversation.

The Safety Cases API (beta, part of the Compliance API) won't supply it. It reads messages listed in a Safety Case, Anthropic's notice about flagged messages, but on Claude Platform on AWS and Claude Models on Google Cloud (Anthropic managed) it can't read a message sent with a user profile. On Claude Platform, an access token can't either. The fallback in these situations is the message's Transcript file in the workspace's Case bucket. That route exists only when the workspace has a Case bucket, so the runbook should note, workspace by workspace, which ones have one.